An administrator at a fintech startup set `traces: true` on a collector listed under `telemetry.forward_to` in her Claude apps gateway configuration. Metrics from Claude Code arrive every day, yet the trace view stays empty.

Opting a destination into traces isn't enough. Traces also require `CLAUDE_CODE_ENHANCED_TELEMETRY_BETA=1` on each client, and the Claude apps gateway doesn't include that variable among the ones it pushes to turn telemetry on. She sets it in the `env` block of a managed policy, the settings the gateway delivers by identity provider group:

```yaml
env:
  CLAUDE_CODE_ENHANCED_TELEMETRY_BETA: "1"
```

Developers approve the variable in the same security approval dialog that the pushed telemetry endpoint already triggers. She sets it to `1` only in policies whose groups she wants traced. Traces can carry full Bash commands, tool inputs, and file paths, so the destination needs suitable access controls and retention.